**Q: How do I add people to Zoom Phone's dial-by-name directory through the API, or take them out of it?**

One path handles adding, removing and listing: `/phone/dial_by_name_directory/extensions`. The partner-built Zoom plugin in Anthropic's knowledge-work-plugins repository lists it under the Dial by Name Directory tag of its Zoom Phone API reference. Send POST to add users to the directory (`AddUsersToDirectory`), DELETE to remove users from it (`DeleteUsersFromDirectory`) and GET to list the users in it (`ListUsersFromDirectory`). The path ends in `extensions`, although the operation IDs in parentheses speak of users. A parallel set of three operations under `/phone/sites/{siteId}/` manages the directory of a particular site.